Subtitle drafts for an indie film are being produced by an agent, and the editor's desktop tool has a "refresh" button. Holding a live connection open for an occasional look at activity seems excessive, so the developer reaches for a plain HTTP library.

Anthropic's Managed Agents supports polling as well as streaming. In the Python SDK, `client.beta.sessions.events.list(session_id=session.id)` returns the session's events in `.data`, and each event has a `type` and an `id`.

```python
events = client.beta.sessions.events.list(
    session_id=session.id,
)
for event in events.data:
    print(f"{event.type}: {event.id}")
```

The SDK is preferred over raw `requests` or `httpx` here. In a hand-rolled poll loop, settings such as `timeout=(5, 60)` or `httpx.Timeout(120)` are per-chunk read timeouts that do not cap a call's total duration, so a trickling response can block forever.